**Shortest request wins, 600 seconds at most**

Two `wait` calls in one Claude Messages API response might ask for 45 and 200 seconds. Anthropic's Python example for async tools would leave them unanswered for 45 seconds at most. A lone request for 1000 seconds is capped at 600, and a request without an integer value leaves the figure at 600. Mixing in any other tool keeps it at the default of 0. The ceiling is `MAX_WAIT_SECONDS`, shared with the tool declaration below, and the lowering is `limit = min(limit, timeout)` applied to each integer `timeout_seconds` input.

```python
MAX_WAIT_SECONDS = 600

{"type": "wait_20261101", "name": "wait", "max_wait_seconds": MAX_WAIT_SECONDS}
```